**Update Bundle Repositories with a list above 1,000 entries**

Update Bundle Repositories can handle a repository list longer than 1,000 entries, which a Bundle filled in claude.ai may have. The Claude Tag API (beta, Claude Enterprise organizations only) lets you read that list, send it back, and remove entries from it. Adding is the restricted operation: the request that adds an entry must also bring the list down to 1,000.